Gareth writes mystery novels and has sketched an interactive detective story. He knows his plot and suspects well, but not how to word instructions for an AI, cope with failures, or coordinate several steps behind the scenes.

Those are the jobs Anthropic says Claude handles in Claude-powered artifacts, the apps built in the Claude app that interact with Claude through an API. Its July 25, 2025 article states: "Claude takes care of the technical details like prompt engineering, error handling, and orchestration logic, allowing you to focus entirely on bringing your idea to life." Prompt engineering is the wording of instructions, and orchestration logic coordinates the app's AI functionality.

Gareth's part is to enable the interactive capability, describe the story app, and give feedback while Claude writes and improves the code.